**I'm drawing a decision table for manual controls, like `oauth_conditional_access`, in Anthropic's Compliance API Security posture results. What does each way of attesting produce?**

The outcome depends on which attestation is in effect:

| In effect | `status` | `rating` | `attestation` |
| --- | --- | --- | --- |
| Completed (`completed`) | `attested_completed` | `passed` | Shown |
| Accepted risk (`accepted_risk`) | `attested_accepted_risk` | `passed` | Shown |
| Failed (`control_failed`) | `failed` | `failed` | `null` |

When nothing is in effect, the control gets `not_attested`, or `attestation_not_enabled` if nobody can attest to it. Both are rated `not_attested`.

The Failed row is the one to watch. Someone did attest, yet the response never shows that attestation, so the `failed` status on the manual control is the trace it leaves in the results.